The tool call frame gives an Inference hooks server (Claude Enterprise only) a partial picture of tool use. Some calls might be omitted, and a response made up solely of such calls triggers no frame. Arguments are included; results aren't. A result shows up only once it's sent back to Claude in a later prompt frame, normally in a `tool_result` block, and some results are swapped for a placeholder or dropped. In Claude Code and Cowork, a result arriving while Claude is busy elsewhere can be a `text` block in a `user` message.